**`custom3p_skill_scan_completed` and `custom3p_plugin_scan_completed`**

`custom3p_skill_scan_completed` is the body of the log record that Claude Desktop on third-party (3P) sends to an organization's OpenTelemetry collector to report the scan of a skill. `custom3p_plugin_scan_completed` is the body used for the scan of a plugin, in Claude Desktop 20.10192.0 or later. Both records come from skill scanning, the feature that checks what users create or upload for signs of malicious content, and they are sent once an administrator has set `otlpEndpoint`.